Five minutes is the figure to design around, measured from the last response that the Claude Messages API stored. It is not a guarantee: the stored conversation can disappear earlier, and it can last longer, though the time the API sets never exceeds 1 hour. That time is decided anew with each stored response, may change from turn to turn, and is outside the developer's control. These numbers describe the lifetime of a message thread, a best-effort beta feature.